One terminal, one login: that was how a developer at a pet-boarding marketplace expected to finish the database swap while restoring self-hosted Claude Managed Agents on Kubernetes. The procedure actually uses two logins and two databases. Here `<database>` and `<role>` are the names in the deployment's connection string.

With the dispatcher, sandbox pods and servers stopped, a database administrator connects to the `postgres` database and renames both databases:

```sql
ALTER DATABASE <database> RENAME TO <database>_upgraded;
ALTER DATABASE <database>_restored RENAME TO <database>;
```

The developer then connects to `<database>`, which now holds the restored data, as `<role>` and runs:

```sql
ANALYZE;
```

That statement rebuilds the statistics that PostgreSQL plans queries with. It may print warnings about system tables, and those can be ignored.